Bringing security, legal, compliance and business stakeholders together in one cross-functional AI governance committee is one step that Anthropic recommends to organizations with significant agent deployments. Alongside the committee, such an organization reviews its policies regularly, creates risk assessment procedures made specifically for agentic systems, and puts new agent deployments through approval processes. Together these are the formal governance framework with stakeholder oversight, the Enterprise-tier governance capability in the guide "Zero Trust for AI agents."